**When Messages became generally available in anthropic-sdk-typescript**

A TypeScript project that upgrades across the 2024-02-13 release of Anthropic's SDK crosses a breaking change: messages became generally available on that date, in version 0.14.0. The earlier step took place on 2023-12-19, when the SDK gained the messages endpoint, streaming helpers for it, and the ability to take the base URL from an environment variable. Those three additions shipped as version 0.11.0.